SIGNATURE_EXPIRED, ROLE_ERROR and SIGNATURE_INVALID are the three signature errors that the Zoom plugin's error-code reference lists for the Zoom Meeting SDK for Web. The plugin is a Claude plugin for Zoom integrations.

- `3705` SIGNATURE_EXPIRED: the JWT signature has expired; generate a new signature with a valid `exp`.
- `3708` ROLE_ERROR: the role in the signature is incorrect; use role 0 (participant) or 1 (host).
- `3712` SIGNATURE_INVALID: signature verification failed; check the SDK secret and verify signature generation.